A university IT coordinator shut off access to a data host in Claude Tag, yet sessions in one research group's channel still reach it. He suspects that his rule failed to save. Another explanation is worth checking first. His rule is a Bundle Domain, an entry in a Claude Tag Bundle that allows or blocks requests in the sessions that can use that Bundle. A block of this kind is not absolute: a Bundle attached closer to the channel can override it.

To check, he can look for a Bundle attached closer to that channel and read its rules with List Bundle Domains, a beta endpoint of the Claude API that shows the hosts a Bundle allows or blocks:

```
GET /v1/organizations/claude_tag/bundles/{bundle_id}/domains
```

A rule there for the same host could explain why the requests get through.